A stamp-collecting app's developer is sketching her own Java wrapper around Claude responses and wants every field as a bare `String` or `Long`. The official library wraps each one in an extra generic type, which strikes her as ceremony, so she asks what dropping it would cost.

That wrapper is `JsonField<T>`, which the Anthropic Java SDK uses for fields in place of a plain `T`. It pays for three things. First, it lets code use undocumented functionality of the Claude API. Second, it allows lazy validation, in which the API response is checked against the expected shape later instead of up front. Third, it represents an absent value differently from an explicitly null one, so a field missing from the JSON isn't confused with a field sent as `null`. A bare Java reference has only `null` for both cases, so her flattened wrapper would lose that distinction.